A research manager at a trade association depends on public figures being current, and he once saw a report ruined when an agency's feed silently delivered half its rows. He asks how a data service would cope with that failure. Twinkle Hub, listed in the Claude marketplace, says its data refreshes daily behind automated quality gates, meaning automatic checks that incoming data must pass. The listing names three triggers: an upstream source breaks, it returns an implausible row count, or it changes structure. In any of those cases the pipeline stops rather than publish bad data. An implausible row count, one of the three, is the trigger that corresponds to the manager's earlier problem.